**Refresh on `list_changed`**

"Refresh on `list_changed`" is a guideline for Model Context Protocol (MCP, version 2026-07-28) hosts that implement progressive discovery, in which the model searches a catalog of tools and loads definitions on demand. It applies if the server declares `listChanged: true` for tools. The host should then open a `subscriptions/listen` stream with `toolsListChanged: true`, and it should re-index the search catalog when the server sends `notifications/tools/list_changed`.